**My Agent Battle health check printed "(no .env.setup — run ./setup.sh first)", but the file is right there. What triggers that line?**

A missing file is only one trigger. The `cwc-fix` health check in anthropics/cwc-workshops tests relay registration like this:

```bash
. .env.setup 2>/dev/null
[ -n "${RELAY_URL:-}" ] && curl -fsS -m 5 "${RELAY_URL%/}/p/${RELAY_KEY}/status" 2>&1 || echo "(no .env.setup — run ./setup.sh first)"
```

It sources `.env.setup`, then requests the relay status URL. The message appears if `RELAY_URL` is unset or if the request fails, so a failed status call also produces it. The event server is tested separately, at `${LEADERBOARD_URL:-http://localhost:8888/api}/leaderboard`, which falls back to `http://localhost:8888/api` when `LEADERBOARD_URL` is not set.